**Decision guide: submitting connectors together with an OAuth app's review**

Anthropic reviews a connector before it turns on the **Continue with Claude** sign-up dialog box in Claude. Signing in with Claude is a beta service. The usual request comes after your OAuth app is **Active** and open to any Claude user, but the Claude Console may let you join the two reviews.

**Can you show your Claude sign-in button to everyone as soon as the app is approved?** If not, leave the connectors out. Once they are included, Anthropic can turn on the dialog box the moment it approves the app.

**Are you about to publish the app?** The publish dialog box might display **Include your connectors**. Test each connector first, then select up to 10 whose servers use this app's client ID. The Console submits them right after the app.

**Is the app already in review?** Look under **Connectors** on the app's **Settings** tab, where **Submit for review** might be available. Use it from your default workspace to add connectors to that same review.

On either route, show the button to everyone when the status becomes **Active**, and check each connector's status. Approval of the app doesn't guarantee approval of a connector.

**Is the connector missing, or without a test button?** Check these causes:

- Your Claude account lacks one of two roles: Console Admin and a role that manages the listing.
- The listing is unpublished, isn't **Verified**, or has more than one server address.
- Its **Authentication requirement** is something other than **Always required**, or the connector displays a form in Claude before it connects.